**Q: Loot boxes: what does `/product-legal:launch-review` check?**

The launch-review skill in the product-legal plugin of Anthropic's claude-for-legal repository has a sector overlay for gaming, loot boxes and in-game currency. An overlay is a list of regimes that Claude surfaces in addition to the base review categories. This one lists:

- loot-box odds disclosure (CA AB 2476-style, plus Chinese, Korean, Belgian and Dutch regimes)
- ESRB / PEGI descriptors (In-Game Purchases, Loot Boxes, Real Gambling)
- state gambling law (games-of-chance vs. games-of-skill lines, sweepstakes promotions law)
- FTC dark-patterns guidance
- platform-store policies (Apple, Google, console)